**Do we have to abandon old threads after adding Asana?**

*Our admin added the Asana connector to Claude Tag halfway through a long planning thread with @Claude. Someone told me only brand-new threads can use it. True?*

Not quite. New threads in Claude Tag do pick up a freshly added connector like Asana without anyone doing anything, provided the connector is on in that channel. Your existing thread can use it too, but you need to ask Claude to use the service by name. In your planning thread, say "Asana" explicitly, for example:

```text
@Claude use Asana to file a task for this.
```